A nurse manager reviews a report on machine-written replies to patients. One nurse sends every suggestion untouched, and another has never used a single one. He wonders which of them, if either, is doing it right.

By the account of Seth Hain, SVP of R&D at Epic, neither is. Epic has an AI capability that drafts replies so physicians and nurses can respond quickly to messages from patients. In a Q&A with Anthropic, Hain said that an individual who uses those drafts without any edit a hundred percent of the time is incorrect, and an individual who uses them zero percent of the time is "also incorrect." His conclusion was that organizations have to be able to monitor that usage, as part of ongoing monitoring of AI in production.